The `/sprint-planning` skill in the product-management plugin of Anthropic's anthropics/knowledge-work-plugins repository offers a tip titled "Leave buffer". It advises planning a sprint to 70-80% of capacity rather than filling it completely, where capacity is the amount of work the team's availability allows. The stated reason is brief: "You will get interrupts."